Threads can end in loose agreement that is hard to chase, because no name or deadline is tied to the work. A decision log entry becomes something you can follow up on when each next step is a line item with an owner and a date. In Claude Cowork, you get that by including in the prompt the words "who owns each next step with the date they committed to".